**How to limit how often and how much the advisor speaks**

The Claude API advisor tool (beta, type `advisor_20260301`) lets the model handling a request, called the executor, consult a higher-intelligence advisor model during generation. Its tool definition takes three optional fields: `max_uses`, `max_tokens` and `caching`. The first two put bounds on the advisor, and they limit different things.

1. **Cap the number of consultations with `max_uses`.** The value is the maximum number of times the advisor can be consulted within one request.
2. **Cap the length of each consultation with `max_tokens`.** The value applies per advisor call and covers everything that the advisor outputs, both thinking and text.
3. **Handle each cap in your result-reading code.** The two caps surface differently.

The following definition allows three consultations per request, each with up to 2,000 tokens of advisor output. Both numbers are example values.

```json
{
  "type": "advisor_20260301",
  "name": "advisor",
  "model": "claude-opus-5-5",
  "max_uses": 3,
  "max_tokens": 2000
}
```

A consultation beyond the `max_uses` cap yields an `advisor_tool_result` block whose `content` is an error object:

```json
{"type": "advisor_tool_result_error", "error_code": "max_uses_exceeded"}
```

Reaching the `max_tokens` cap does not produce that object. The result block instead carries `stop_reason: "max_tokens"`, and a truncation note is added to the end of the advice, so the executor sees that the guidance was cut short.